**Using a non-system `bwrap` or `socat` with the Claude Code sandbox on Linux**

Placing a custom `bwrap` or `socat` earlier on `PATH` stopped being enough on Linux with Claude Code 2.1.346. That release, from December 11, 2026, marked the change as breaking: the sandbox launches the system's versions of both programs regardless of `PATH` order. To choose other copies, use the managed settings `sandbox.bwrapPath` for `bwrap` and `sandbox.socatPath` for `socat`.